**Q: If an implementer hits an UNKNOWN row in the Claude Code Migration Kit's gap inventory, I assume the batch has to wait until I've answered the question?**

The batch keeps moving. A row becomes UNKNOWN when it stays contested by a skeptic reviewer after one revision, but it still gets a deterministic translation. That translation is the most conservative representation the target language offers, plus a greppable TODO marker. An implementer who meets the row ports the code mechanically with that translation. The kit's gap inventory prompt states the aim: the open question "survives as a searchable artifact, not a stalled batch."